**Q: Which full CLAUDE.md templates does claude-md-improver come with?**

There are four. The `templates.md` reference file of the claude-md-improver skill, found in the claude-md-management plugin in Anthropic's claude-plugins-official GitHub repository, provides these complete templates for a CLAUDE.md file:

1. **Project Root (Minimal)**
2. **Project Root (Comprehensive)**
3. **Package/Module**
4. **Monorepo Root**

The first two are both meant for the root of a project and differ in how many sections they carry. Package/Module is for packages within a monorepo or for distinct modules. Monorepo Root covers the top level of a monorepo and includes a table of its packages. All four are Markdown outlines with angle-bracket placeholders such as `<Project Name>` and `<command>` to fill in.